# How far a skill deny rule reaches in Claude Code

Permission rules in Claude Code refer to skills in two basic patterns. `Skill(name)` matches a name exactly, and `Skill(name *)` matches it as a prefix with any arguments, as in the deny rule `Skill(deploy *)`. An allow rule such as `Skill(commit)` or `Skill(review-pr *)` skips the prompt without confining Claude to the skills named. Deny rules need closer study, because a skill can be known by several names and a deny rule often blocks more than the text written in it.

An **alias** is a second name for a skill. The bundled `/code-review` skill has the alias `/review`, so denying `Skill(review)` blocks `/code-review` as well.

An **unqualified name** has no prefix. A deny rule of `Skill(deploy)` also stops a nested skill listed as `apps/web:deploy`. This depends on the version: before v2.1.260, Claude Code didn't block a nested skill listed under its qualified name when the rule gave only the unqualified one.

A **skill synced from claude.ai** can also arrive in a session as a plugin delivered by Claude Desktop, and denial works in both directions. `Skill(anthropic-skills:deploy)` names the synced skill and blocks its plugin delivery too. `Skill(deploy:deploy)` names the plugin form and blocks the synced skill too.

The **parameter form** puts `skill:` before the name:

```text
Skill(skill:deploy)
```

As a deny rule, this blocks the skill under whichever name Claude uses to call it, its alias and display name included.